**Q: Does RAG mode in a Claude project knock out web search or Research?**

It doesn't. Retrieval augmented generation (RAG) for projects works with all Claude features, including web search, extended thinking, and Research.

RAG concerns how Claude reaches your project knowledge. Once that knowledge approaches or exceeds the context window limit, Claude automatically switches from loading all project content at once to searching it with a project knowledge search tool. A large, RAG-enabled project can therefore draw on your uploaded documents while you go on using web search, extended thinking, or Research. RAG for projects is available on paid Claude plans: Pro, Max, Ultra, Team, and Enterprise.